Some workloads that call Claude through AWS must give a credential to another process. An LLM gateway might forward the requests, a serverless function might make them, or a tool might accept bearer tokens while lacking support for SigV4 (AWS Signature Version 4 signing). One option is a long-lived key created in the AWS Console. Claude Platform on AWS offers an alternative for these cases: generate a short-term API key from your AWS credentials and pass that along instead.